**Where do I switch on IP restrictions? I flipped a toggle yesterday and nothing seems blocked.**

Check whether you saved. IP allowlisting, a beta feature that admits covered requests only from IP ranges you list, is enabled with the **IP allowlist** toggle, and that toggle has no effect until you save.

Its location depends on the kind of organization. For Claude Platform, open the Security page in the Claude Console at platform.claude.com/settings/security. For Claude Enterprise, go to claude.ai, open **Organization settings**, and choose **Organization and access**. Turn the toggle on there, add your ranges, click **Save**, and confirm.